**`ttlMs` and `cacheScope` in MCP resource results**

`ttlMs` and `cacheScope` are the two caching hints in a `resources/read` result of the Model Context Protocol (MCP), version 2026-07-28. `ttlMs` says how long the client may consider the result fresh, measured in milliseconds. A `cacheScope` of `"private"` means that caches must not share the result across authorization contexts. An example result includes these fields:

```json
{
  "ttlMs": 60000,
  "cacheScope": "private"
}
```